**Q: I spent a while tuning my personal Claude Code cloud environment, and now the team wants it. Do I have to rebuild it as a shared one and repoint my scheduled tasks?**

Not if you're an Owner on a Team or Enterprise plan. In the environment selector, open the environment for editing and share it from the **Who can use it** row. It keeps its ID, so sessions and scheduled tasks that already use it aren't affected. After that, every member of the organization can see it and start sessions in it.

The **Default** environment is the exception and can't be shared this way. Check the environment variables before sharing, because members' sessions read them and secrets don't belong there.